**One call waits for approval without a session-wide pause in Claude Managed Agents**

Approval code that listens solely for `session.status_idle`, the event a Claude Managed Agents session normally emits when it pauses for a `user.tool_confirmation`, can miss a request. In one configuration, nothing waits except the call that asked for confirmation, and the idle event is not guaranteed to be sent. That configuration is async tools. A tool-use event whose `evaluated_permission` is `"ask"` is the one that can be answered with a confirmation.